# Questions about direct plugin sharing in the Claude apps

These answers apply to claude.ai and the Claude desktop app on Team and Enterprise plans.

**I shared my plugin with a teammate who no longer needs it. How do I take it back?**
Open the plugin, select **Share** again, and remove the teammate from the list of people with access. The plugin stops loading for them.

**Can I pass along a useful plugin that I added from a marketplace?**
Not with **Share**. You can share only plugins you created or uploaded yourself. The same limit applies to plugins your organization provides. If you see **Share** on one of those, it just copies a link to the plugin's page or shows who has access.

**Does anyone have to approve a share?**
No. Sharing needs no approval, and it reaches only the people you name. Publishing to your organization's library is different: it can reach the whole organization, and when an Owner has set **Publishing** to **Requires review**, it waits for an Owner's approval.

**My organization turned direct sharing off after I shared a plugin. Can I still remove someone?**
Yes. When the share dialog says "Direct sharing is turned off for your organization", **Share** still lets you remove people. You can't add anyone until an Owner turns sharing back on for your organization or your role.